Claude 5-generation models with vision support, the stable feature for image input, number thirteen:

- Fable: `claude-fable-5-2`, `claude-fable-5-1`, `claude-fable-5`
- Mythos: `claude-mythos-5-2`, `claude-mythos-5-1`, `claude-mythos-5`
- Opus: `claude-opus-5-6`, `claude-opus-5-5`, `claude-opus-5`
- Sonnet: `claude-sonnet-5-6`, `claude-sonnet-5-5`, `claude-sonnet-5`
- Haiku: `claude-haiku-5-5`

The model `claude-mythos-preview` accepts images too. Several 4.x models are supported in addition to these.